**Q: When Claude Code runs a Bash command or edits a file, I'd expect our OpenTelemetry audit events to show some Claude service account as the actor. Which account should I search for?**

In a session that a developer starts, search for the developer. Claude Code doesn't act under a separate service account there. Each event carries the authenticated user's identity in its standard attributes, such as `user.email` when the person is signed in with a Claude account, so MCP tool calls, Bash commands, and file edits are attributed to that developer.

Claude Tag channel sessions are different. In those, Claude works as your organization's shared identity, and `user.account_uuid` doesn't identify individual people.